**Quick reference: which IAM action permits which Enterprise Frontier Safeguards setup task**

You sign in to set up Enterprise Frontier Safeguards (EFS, in beta) on Claude Platform on AWS with an IAM principal, and that principal must be permitted to set up storage. `AnthropicFullAccess` already carries the permission. A policy that you write yourself has to allow the ten `aws-external-anthropic` actions in this table on `Resource: "*"`, whether or not the "IAM actions for Claude Platform on AWS" page lists them. A storage destination is the connection that you make to your bucket.

| To do this | Allow |
| --- | --- |
| Connect a storage destination | `RegisterAccountExternalStorage` |
| Run **Test setup** | `ActivateAccountExternalStorage` |
| View one destination | `GetAccountExternalStorage` |
| List your destinations | `ListAccountExternalStorages` |
| Change a destination's display name | `UpdateAccountExternalStorage` |
| Delete a destination | `DeregisterAccountExternalStorage` |
| See what Anthropic has approved for your organization | `GetAccountPrograms` |
| See the organization's policy for new workspaces | `GetAccountWorkspacePolicy` |
| Change that policy | `UpdateAccountWorkspacePolicy` |
| Change the Compliance API setting | `UpdateComplianceSettings` |

Deleting a destination removes the destination only, and your S3 bucket stays in place. A destination can't be deleted once a workspace uses its bucket.

The table is not the whole policy. Adding your bucket and key and then turning EFS on for a workspace also takes these actions, which the IAM actions page does list:

- Console: `AssumeConsole`
- Workspaces: `CreateWorkspace`, `ListWorkspaces`, `GetWorkspace`, `UpdateWorkspace`
- Keys: `RegisterKey`, `ListKeys`, `GetKey`

The principal further needs `sts:GetWebIdentityToken` and `sts:TagGetWebIdentityToken`, plus a key's KMS permissions if it will attach that key.